**What are my options for scaling back Claude Code Review? I don't want it to be all or nothing.**

It isn't. From **Organization settings > Claude Ship** on claude.ai, an Owner or Claude Ship admin can turn Code Review off for a single repository, for a whole GitHub organization, or for everything, and can also remove a repository from the list. Removal isn't available while the repository's GitHub organization is covered as a whole.

One catch affects billing. Even when a repository's **Code review** switch or the main switch under **Review** is off, a Claude Approvals policy can start billed reviews. Change the policy or turn off Approvals to stop those.